**Q: Can someone show the full Zod setup for getting structured data from an agent in the TypeScript Claude Agent SDK? I know Zod well, I just want the wiring.**

There are four steps. Define the shape with `z.object`, derive a TypeScript type with `z.infer`, convert the Zod schema to draft-07 JSON Schema (the SDK rejects schemas that declare newer versions, and Zod defaults to 2020-12), and pass the result to `query()` from `@anthropic-ai/claude-agent-sdk` in the `outputFormat` option.

```typescript
import { z } from "zod";
import { query } from "@anthropic-ai/claude-agent-sdk";

const FeaturePlan = z.object({
  feature_name: z.string(),
  summary: z.string(),
  risks: z.array(z.string())
});

type FeaturePlan = z.infer<typeof FeaturePlan>;

const schema = z.toJSONSchema(FeaturePlan, { target: "draft-7" });

try {
  for await (const message of query({
    prompt: "Plan how to add dark mode support to a React app.",
    options: { outputFormat: { type: "json_schema", schema } }
  })) {
    if (message.type === "result" && message.subtype === "success" && !message.is_error && message.structured_output) {
      console.log(message.structured_output);
    }
  }
} catch (error) {
  console.error(`Session ended with an error: ${error}`);
}
```

The validated data arrives in the result message's `structured_output` field.